The builder of a marine weather-briefing service heard that the newest models come with a storage rule. His workaround is to pin an older version in the same family, Claude Fable 5, in place of Claude Fable 5.2.

Pinning doesn't avoid the rule, because both versions are Covered Models. Anthropic gives that designation to seven models:

* Claude Opus 5.6
* Claude Fable 5.2, Claude Fable 5.1 and Claude Fable 5
* Claude Mythos 5.2, Claude Mythos 5.1 and Claude Mythos 5

Each one requires 30-day data retention unless the organization qualifies to use it with zero data retention. Changing providers doesn't lift the requirement either, as it applies wherever Covered Models are offered. If his Claude API organization uses standard data retention, it already satisfies the requirement and any workaround is unnecessary.